An unavoidable edit to the history of a Claude Sonnet 5.6 conversation fails with a 400 error by default once thinking blocks are sent back. A beta stopgap discards the failing blocks, at the risk of higher output tokens, and names them in the response's top-level `input_transformations` array (`inputTransformations` in Java and PHP, `InputTransformations` in C# and Go). For the rest of the conversation, send the `thinking-binding-controls-2026-08-01` header with a body like this:

```json
{
  "model": "claude-sonnet-5-6",
  "max_tokens": 16000,
  "thinking": {
    "type": "adaptive",
    "block_binding": { "prefix_mismatch_behavior": "drop_block" }
  },
  "messages": [{ "role": "user", "content": "..." }]
}
```

Java and PHP spell the field `prefixMismatchBehavior`, while C# and Go use `PrefixMismatchBehavior`.